`ANTHROPIC_IDENTITY_TOKEN_FILE` and `ANTHROPIC_IDENTITY_TOKEN` are the two environment variables that give the Anthropic SDK an identity provider's JWT for Workload Identity Federation. The first holds a filesystem path. The SDK reads that file again at each token exchange, so a projected token that rotates on disk is always current. The second holds the JWT itself as a string and suits platforms that inject the token as an environment variable.

```bash
# Path to the JWT
export ANTHROPIC_IDENTITY_TOKEN_FILE="/var/run/secrets/anthropic.com/token"

# Or the literal JWT
export ANTHROPIC_IDENTITY_TOKEN="eyJhbGciOiJSUzI1NiIs..."
```